Four cases escape the Anthropic SDK for Java's rule against new runtime checks: a null check on an optional value, a value deciding a security or permission question, a tool runner parsing a model's tool input into the tool's declared type, and reading into a possibly non-object error body where that read would otherwise throw (its fields still pass through as-is). Otherwise, an avoidable new check of an API response, including tool input, or a type check of input the caller's types cover is Important. The repository's REVIEW.md rejects robustness, idiom and clearer errors for values that would fail anyway as reasons.